In-house users of Anthropic's commercial-legal plugin see no matter machinery by default, because `Enabled` under `## Matter workspaces` in the practice-level CLAUDE.md is set to `✗` and practice-level context applies. With workspaces turned on and no active matter, the user is asked which matter the request concerns and can either run `/commercial-legal:matter-workspace switch <slug>` or answer `practice-level`. This check is written into the escalation-flagger skill in the anthropics/claude-for-legal repository.